`Invites.New` and `Invites.Get` are two methods of the beta service `client.Beta.Organization.Invites` in the Anthropic Go SDK. `New` creates an organization invite by sending POST /v1/organizations/invites, with a body of type `anthropic.BetaOrganizationInviteNewParams`. `Get` retrieves an existing invite by sending GET /v1/organizations/invites/{invite_id}, with the invite ID passed as a string. The two methods have the same result pair: a pointer to `anthropic.BetaOrganizationInvite` and an `error`.

```go
client.Beta.Organization.Invites.New(ctx context.Context, body anthropic.BetaOrganizationInviteNewParams) (*anthropic.BetaOrganizationInvite, error)
client.Beta.Organization.Invites.Get(ctx context.Context, inviteID string) (*anthropic.BetaOrganizationInvite, error)
```